**Letting `curl` reach a particular host from a Claude Tag channel**

When Claude runs `curl` or a similar command in a Slack channel and Agent Proxy refuses the host, the cause is typically Claude Tag's deny-by-default network access. If the service requires credentials, set it up as a connector. Otherwise an admin allows each needed host by adding it as a domain that applies to that channel, then retries in a new thread to see the request succeed. One place to do this is a bundle that covers the channel, using **Add > Domain** on the bundle's page.